**Six Messages requests from one question**

Six `POST https://api.anthropic.com/v1/messages` lines appeared in a Claude Cookbook notebook's log after one question, "Compare revenue growth of Uber and Lyft from 2020 to 2021". The count broke down as 1 + 4 + 1: an opening request ahead of the sub-question list, one for each of the 4 sub-answers, and a closing request. That Python recipe, published March 1, 2024 and configured for Claude Opus 5.5, was running LlamaIndex's `SubQuestionQueryEngine`, where one query means multiple Claude API calls.